Whether a struggling math student needs a conceptual scaffold or a procedural one can depend on assessment evidence, so that evidence can switch the type of support rather than merely fine-tune it. Formal scores are not the only useful input, since a casual remark that students froze at an area model can help aim the prerequisite warm-up. On these grounds the `k12-lesson-differentiation` skill's math reference, in anthropics/k12-teacher-skills, ranks its formative-assessment follow-up, asked after the tiered plan is delivered, as the highest-stakes follow-up of any subject.